Omari writes a short Python script to read the CSV files that his tenant administrator downloads from the **Analytics** page of the Claude for Government tenant admin portal, which is in beta. The script can't find the first column by name, and printing the header shows an odd character in front of it.

The cause is the file encoding. These CSV files are UTF-8 with a byte order mark, a marker at the very start of the file, and any script that reads them should be set to expect it. In Python, the `utf-8-sig` encoding handles the mark:

```python
import csv

with open("totals.csv", encoding="utf-8-sig", newline="") as f:
    for row in csv.DictReader(f):
        print(row["active_users_counted_once"])
```

With that setting, the header names in Omari's **Totals** file read cleanly.